`notifications/cancelled` is the JSON-RPC notification method for cancellation in the Model Context Protocol (MCP), specification version 2026-07-28. Its `params` object carries `requestId`, which identifies the request to cancel, and may carry `reason`, an optional string that can be logged or displayed.

```json
{
  "jsonrpc": "2.0",
  "method": "notifications/cancelled",
  "params": {
    "requestId": "123",
    "reason": "User requested cancellation"
  }
}
```

Clients send this message on the stdio transport. On Streamable HTTP it is neither required nor expected from a client.